The managing partner of a small advisory firm is deciding which Claude add-ons to introduce at the next staff meeting. One of them carries Vanguard's name, and she wants to know who it was built for and what it claims to help them do.

The add-on is Vanguard Advisor Tools, a connector in the Claude marketplace, and its intended users are advisors. According to its listing, the connector returns detailed model portfolio data "so that advisors can research and compare solutions and move from analysis to implementation with conviction." That wording is the listing's own claim about its purpose.

The research and comparison rest on the data returned for a target portfolio, including expense ratios, asset class, start date and portfolio characteristics. Because the connector is read-only, what it supplies her advisors is information to research and compare.